**Fine-tuning and specialization: the case of Claude 3 Haiku**

A general model serves many tasks. Fine-tuning, a popular method of improving model performance, makes a customized version of that model and trains it to excel at highly tailored workflows. Anthropic's July 10, 2024 announcement of fine-tuning for Claude 3 Haiku in Amazon Bedrock shows what such customization is meant to change.

One change concerns knowledge. Anthropic says that fine-tuning encodes company and domain knowledge into Claude 3 Haiku, which allows it to excel, compared to more general models, in the areas that are crucial to a business. The domain-specific actions it names are classification, interactions with custom APIs, and industry-specific data interpretation.

A second change concerns the form of the output. In Anthropic's account, a fine-tuned Claude 3 Haiku can produce consistently structured, brand-aligned responses that follow exact specifications. Standardized reports and custom schemas are the examples given, and Anthropic ties this consistency to compliance with regulatory requirements and internal protocols.

Anthropic illustrated the classification case with an experiment of its own. It fine-tuned Claude 3 Haiku to moderate online comments on internet forums, a job that included identifying insults, threats and explicit content. Classification accuracy rose from 81.5% to 99.6%, and tokens per query fell by 85%. These figures are Anthropic's reported results for that one moderation task.